**Two tokens, one exchange: audience and lifetime in Idira SWA federation**

Calling the Claude API from an Idira Secure Workload Access (SWA) workload involves two separate tokens. The first is the JWT-SVID, a short-lived JSON Web Token that SWA issues to carry the workload's SPIFFE ID. The second is the Anthropic access token, which the workload receives by presenting the JWT-SVID through Workload Identity Federation. A federation rule in the Claude Console governs that exchange.

The JWT-SVID is controlled partly by its *audience*, the list of services it is meant for. Request it for `https://api.anthropic.com` alone. Suppose a developer added a second service's audience so that one token could serve both purposes. That second service, having received the token, could then present it to Anthropic. Leaving `audience` out of the rule does not remove the check: the rule still looks for `https://api.anthropic.com`.

In Python, the third-party `spiffe` package (`pip install spiffe`) makes the audience explicit. `JwtSource` connects to the SWA Agent socket given by `SPIFFE_ENDPOINT_SOCKET`, and `fetch_svid` accepts the audience as a set of strings, here with one member:

```python
from spiffe import JwtSource

AUDIENCE = "https://api.anthropic.com"
jwt_source = JwtSource()


def fetch_jwt_svid() -> str:
    svid = jwt_source.fetch_svid(audience={AUDIENCE})
    return svid.token
```

The access token is controlled by the rule's `token_lifetime_seconds` field, which limits how long each issued token lasts. A rule might set `"token_lifetime_seconds": 600`.

The two tokens meet again at refresh time. Each time the Anthropic SDK needs another access token, it goes back for a JWT-SVID. With a token provider such as `fetch_jwt_svid`, it calls the function. With spiffe-helper, it rereads the file named by `ANTHROPIC_IDENTITY_TOKEN_FILE`.